# Briefing for Technical Leaders: Why Execution Decides Agentic Coding Adoption

**Subject.** Findings and recommendations from Anthropic's article "How to scale agentic coding across your engineering organization." Agentic coding tools are those that understand broader context and handle multi-step tasks, in contrast to basic code completion.

**Main finding.** Work with engineering teams across different industries surfaced a common pattern, the article reports. The specific tool matters less to successful adoption than the organization's approach to workflow changes, skill development, team dynamics and success measurement.

**What is at stake.** Anthropic contrasts two outcomes. Teams that deploy thoughtfully see meaningful improvements in development velocity and in engineer satisfaction. Teams that rush deployment without proper planning meet resistance, get inconsistent results and have difficulty demonstrating value.

**Recommended pace.** Avoiding a rush does not mean moving slowly. The article rejects lengthy pilot phases as well as deployment to everyone at once, and it favors building expertise incrementally while keeping momentum. The sequence has three steps: start with super users, launch with a hackathon, and scale through internal expertise.

**Training.** For the third step, the article recommends that the pilot group of super users shift into an advisory role as usage grows. These advisers run workshops, produce educational content and act as resources for colleagues who hit problems. In Anthropic's account, this approach tends to work better than external training programs. The stated reasons are that internal champions understand the specific environment, can supply examples from actual projects and know the organization's pain points.